**`setup-token`: the key inside `tunnel-setup`**

`setup-token` is the key under which a Helm install of a Claude Enterprise MCP tunnel keeps its setup token, inside the `tunnel-setup` Secret. These commands remove any earlier Secret, prompt for the token, and create the Secret again:

```bash
kubectl -n mcp-tunnel delete secret tunnel-setup --ignore-not-found
(
  printf 'Setup token: '; read -rs TOKEN; echo
  [ -n "$TOKEN" ] && printf %s "$TOKEN" |
    kubectl -n mcp-tunnel create secret generic tunnel-setup \
      --from-file=setup-token=/dev/stdin
)
```

Success prints `secret/tunnel-setup created`. When the earlier Secret contains the wrong credential, note which one before deleting it. Docker Compose has no such step, since its setup asks for the token. Substitute your install name for `mcp-tunnel` if it differs. Research preview tunnels require release 3.0.0 or later.